**Q: I've always run slide decks through PyPDF and fed the extracted text to a model. Surely that's still the right pipeline for Claude?**

For slide decks it's often a poor choice. Packages like PyPDF can extract text from a deck, but decks tend to be heavy on charts and graphs, so a model working from the extracted text struggles to access the information it actually needs. Claude's PDF support is a good replacement: you send the PDF itself to the Claude API as a base64 `document` block alongside your question, and it is processed with both extracted text and vision. The Claude Cookbook recipe on slide decks (March 3, 2024) lists two limitations: a request can include 100 pages in total across all documents, and multimodal PDFs can cause problems in embeddings for retrieval-augmented generation (RAG).